Pass at low effort, drop one tier, pass at low effort again: that sequence located the eventual cheapest winner when a measured Claude migration on an ordinary-workload eval was replayed. The second pass carried a condition, since the lower tier cleared the quality floor only with leftover prompt material removed. One question stayed unasked in the real program, namely whether the next tier down could pass as well, and the replayed procedure would have probed it. That procedure, entering at the highest cost-plausible new-generation tier and descending on each pass, is the model × effort walk.